Running a Claude Managed Agents agent autonomously takes more than the agent alone. It needs an environment, credentials and initial events, and it may also have a schedule. The object that ties an agent to all of these is called a deployment, a configured instance of that agent. Terraform configurations read one through the `anthropic_beta_deployment` data source, part of the public beta Anthropic Terraform provider whose source address is `anthropics/anthropic`.